Seconds after linking a Claude workspace to the company's Google Cloud Storage bucket, the engineer on a weather briefing service sees a success response and reaches for the switch that routes all users to that workspace.

It's too early. With Enterprise Frontier Safeguards (EFS, in beta), a successful Admin API attach changes the status of the External Storage, Anthropic's record of the bucket, to `active`, but the attach doesn't take effect right away.

Send test requests with no sensitive data to the workspace and confirm that new objects arrive in the bucket. Then wait 10 more minutes, because Anthropic's servers don't all pick up the change at once. Until then, the workspace's Sealed Safety Data might go to Anthropic-managed storage. If another workspace already writes to this bucket, new objects prove nothing about this change, so ask your Anthropic account team before sending real traffic.